**Where a tool change goes in the request**

To alter the tool set during a Claude API conversation and keep the cached prefix, an application appends a message with the `system` role to `messages[]` and describes the change in its content. This Python message surfaces a tool already declared in `tools[]`:

```python
{"role": "system", "content": [
    {"type": "tool_addition", "tool": {"type": "tool_reference", "name": "get_forecast"}},
]}
```

The mechanism is in beta, needs the `inline-tools-2026-09-15` or `mid-conversation-tool-changes-2026-07-01` header, and excludes Claude Sonnet 5 while covering models like Claude Sonnet 5.6. Its two block types are `tool_addition` and `tool_removal`.